**Q: Fine, Diode's engineers preferred Claude Sonnet 4.5's circuit designs. But what was it doing differently?**

Anthropic pointed to two differences when it reported the results on December 12, 2025. Compared to the other models in the blind evaluation, listed as Claude Opus 4.1 and Claude Sonnet 4, Claude Sonnet 4.5 was more likely to pick up on small nuances in the documentation material. It was also better at following the conventions and semantics of Diode Computers' toolchain. The task being judged was the auto-generation of reference designs, in which the model reads a chip's documentation and writes a schematic in Zener, Diode's language for printed circuit boards.